**Showing what a session has cost so far in Claude Desktop on 3P**

An organization that wants its status line (one line of custom text above the message box, available in Claude Desktop 4.4212.0 or later) to show session spending can take an estimate from the JSON its program receives on standard input. The figure is in US dollars, is never written with an exponent, and carries at most six decimal places. It may not match the provider's bill and is meant only for display. Two conditions must hold for Claude Desktop on third-party (3P) to send it: `inferenceModelPricingEnabled` is on, and an estimate exists for the session. The field is `cost.total_cost_usd`.